**Briefing: the Seismic plugin in the Claude marketplace**

Seismic has a plugin listing in the Claude marketplace, at claude.com/marketplace/plugins/seismic. The listing sums up the plugin's purpose in one line: "Connect Claude to Seismic MCP for generative search." An "Add to Claude" link accompanies that line.

The component that makes the connection is named the Seismic MCP Connector for Claude. Its marketplace listing says that the connector provides two things, secure authentication and scoped access to Seismic. The listing also states what these are for: they enable Claude to generate accurate, context-aware responses that are grounded in approved content and tools. These descriptions of security, scope and accuracy are the listing's own claims about the connector.

Three tools come with the connector:

1. `generative_search_for_retrieving_contents`
2. `generative_search_for_answer_or_summary`
3. `generate_livesend_link`

The first two names share the prefix `generative_search`, which matches the purpose given in the plugin's one-line summary. They differ in their endings, with one naming the retrieval of contents and the other naming an answer or summary. The third name, `generate_livesend_link`, has no search prefix and refers to generating a link. The marketplace listing gives all three tools by name only.